**I'm reviewing a teammate's pull request that splits several actions out of bash into separate tools for our Claude API agent. What counts as a good justification?**

Check each new tool against four reasons. A dedicated tool gives the harness (your code that handles Claude's tool calls) typed arguments in place of an opaque command string, and that pays off in these cases:

1. **Security boundary:** the action needs gating, as with a `send_email` tool held for user confirmation.
2. **Staleness checks:** an `edit` tool rejects a write when the file changed since Claude last read it.
3. **Rendering:** the action benefits from custom UI, such as a question shown as a modal.
4. **Scheduling:** read-only tools like `glob` and `grep` can be marked parallel-safe.

Ask your teammate which of these each tool serves.